**Q: State config file in the fraud-detection policy crawl: what name, what location, what fields?**

According to `state-policy/CRAWL.md` in the fraud-detection skill of Anthropic's healthcare plugin (anthropics/healthcare), each state gets a file called `<state>.json`, named with the lowercase 2-letter state code. It sits beside `ny.json` and has the same shape as that file:

```
name
kind:"state-policy"
state
index
fetchVia
out:"policy/<st>"
docs:[{title, detector, url, pp}]
```

`kind` has the value `"state-policy"`, and `out` follows the pattern `policy/<st>`. The `docs` array holds the state's Medicaid policy documents, each with four fields: `title`, `detector`, `url` and `pp`. The crawl writes one such config per tick of its loop.